**Our AI security server blocked one message, and now every follow-up in that chat gets blocked too, even harmless ones. Is something stuck?**

Nothing is stuck. Inference hooks, the Claude Enterprise feature that sends governed prompts to your organization's AI security server for an allow or deny verdict, work on requests that each include the whole conversation. The denied message therefore travels again with every later message. If your server evaluates the full transcript, it finds the same content and denies those requests as well.

To get going again, the user has to take the denied content out of whatever the app sends next. That includes any file that Claude would read again. The steps for removing it differ by app.